An unanswered `tool_use` block in the last stored response needs attention when an application ends an async tool call early on the Claude Messages API. A typical case is a held wait call: Claude called the `wait` tool, and the application delayed its reply while slow work ran. The reply goes in the same message as the `failed` result, and the recommended text for a wait call is `A result arrived.` The message contains both blocks:

```json
[
  {
    "type": "tool_result",
    "tool_use_id": "toolu_02",
    "content": "A result arrived."
  },
  {
    "type": "tool_result",
    "tool_use_id": "toolu_01",
    "content": "Job 5. This tool call was stopped before it finished. Its outcome is unknown.",
    "status": "failed"
  }
]
```